Picking a model on Claude Platform on AWS for an agent that should answer users while a minutes-long test run is in progress means choosing from the Fable, Opus, Sonnet, and Haiku families. The supported versions are Claude Haiku 5.5; Claude Sonnet 5, 5.5, and 5.6; Claude Opus 4.8, 5, 5.5, and 5.6; and Claude Fable 5, 5.1, and 5.2. None of the Claude Mythos models is supported there. What the agent relies on is async tools on the Messages API, in which a `status: "running"` tool result keeps the test call open.